**Briefing: oversight and compliance in Claude for Financial Advisors**

**Design principle.** Anthropic built Claude for Financial Advisors, its suite of connectors and workflow skills for advisors, so that the advisor stays in control. Critical tasks require approval. Claude prepares briefs, summaries and draft analyses for review, and it stages administrative actions, such as CRM updates or draft client communications, for the advisor to review and approve.

**What stays with people.** Investment recommendations, client communications, compliance determinations and other regulated activities remain subject to human review and approval.

**The compliance skill.** Compliance and AI policy is one of eight skills in the Claude for Financial Advisors plugin. It does the following:

- It highlights content that may warrant additional compliance review, based on criteria that the user configures.
- It screens client-facing language against the SEC Marketing Rule to flag potential issues.
- It helps firms document review activities within their existing governance and recordkeeping processes.
- It includes a self-guided AI-policy workflow that helps firms document their use of AI under SEC rules.

**The other skills.** The remaining seven are Advisor onboarding, Alternative investments brief, Estate and tax brief, Portfolio rebalance review, Post-meeting notes and follow-up, Pre-meeting prep, and Prospect intake. Every skill addresses a specific moment in an advisor's day and routes to tools already in use at the firm. Firms may take them unchanged from Anthropic's Claude for financial advisors skill repository or adapt them to their workflows, service model and house style.

**What outside firms said.** In Anthropic's announcement, Mercer Advisors stated: "Claude helps our teams to work seamlessly across clients' financial lives, while judgment and accountability stay with the advisor." BlackRock called its work with Anthropic an important step in bringing its portfolio intelligence and asset allocation expertise to more advisors.